`quote-build` and `rfq-to-quote`, the skills in the Claude for Manufacturing plugin that consume a plant's machining data, have a defined fallback when that data is missing. Hours derived from a drawing run on library defaults, rank as first-principles estimates, and carry the label "library defaults, not plant data". An assumed setup or tool-change figure is used in that case, and it is named in every variance it drives. The behaviour is listed under "Machining data" in the plugin's degradation map.